**`setup/create-agent.ts` and `setup/update-agent.ts`**

`setup/create-agent.ts` and `setup/update-agent.ts` are two scripts in the Chat SDK × Claude Managed Agents quickstart (`managed-agents/chat-sdk` in anthropics/claude-quickstarts). The first performs one-time provisioning of the analyst agent and its environment, meaning the agent's sandbox. The second takes the edited config in `setup/agent-config.ts` and pushes it onto the agent that already exists, as a new version. The npm commands for these two jobs are:

```bash
npm run setup          # one-time: creates the agent and its environment, prints their IDs
npm run update-agent   # pushes the edited config as a new version
```